Managers at Dmitri's company keep typing the same request for a team summary, and they often misspell the team's name. He wants a reusable request with suggestions while typing. In v2 of the MCP TypeScript SDK this is a prompt, a message template that a user invokes by name. `server.registerPrompt` takes a name, metadata with an `argsSchema`, and a handler that returns `messages`. Wrapping an argument in `completable(schema, value => suggestions)` lets clients autocomplete it as the user types:

```typescript
const TEAMS = ["engineering", "marketing", "sales"];

server.registerPrompt(
  "example_team_report",
  {
    title: "Team report",
    description: "Summarize who is on a team",
    argsSchema: z.object({
      team: completable(z.string().describe("Team name"), value => TEAMS.filter(team => team.startsWith(value)))
    })
  },
  async ({ team }) => ({
    messages: [
      {
        role: "user",
        content: { type: "text", text: `Use example_search_users to find everyone on the ${team} team, then summarize the team in a short table.` }
      }
    ]
  })
);
```

`completable` is imported from `@modelcontextprotocol/server`; `example_search_users` is a tool on the same server.